**Briefing: Who Polishes a Proof in the math-olympiad Plugin**

**Subject.** The presentation pass, a stage of the math-olympiad plugin in Anthropic's claude-plugins-official GitHub repository, set out in the reference file presentation_prompts.md.

**When it happens.** The pass begins after a proof has been verified correct.

**Who performs it.** A fresh subagent does the work, receiving the Presentation Pass Prompt and the verified proof. It must not have discovery context. The file treats this isolation as the whole point: the agent that sweated through the discovery is too attached to its scaffolding to find the cleanest wording.

**What it is told.** The prompt opens by ruling out re-checking: "Your job is not to check it — it is correct. Your job is to find the **cleanest presentation**." It adds that the order in which a proof was discovered is almost never the order in which it should be read.

**What it does.** The subagent answers six questions in a fixed order:

1. Hindsight shortcuts
2. Overkill
3. What to cut
4. Lemma granularity
5. Order
6. Step names

It then outputs clean LaTeX using the skill's template.

**One question in detail.** The third question asks which steps verify without illuminating. The prompt describes what discovery leaves behind as "a debris field" made of sanity checks, abandoned dead ends and remarks that are never used, and it instructs the subagent to delete them. Any paragraph whose removal leaves the proof intact in the reader's head is to be removed.